**Q: Is the Claude Academy course for K-12 teachers just written by Anthropic's tech people? I'm skeptical that they know what a classroom is like.**

It wasn't made by Anthropic alone. "AI Fluency for pK–12 educators" on Claude Academy was created in partnership between Anthropic, the maker of Claude, and Teach For America, a leadership development organization with a network of more than 72,000 leaders who started in the classroom. The course draws on research with pK–12 educators about their actual needs, concerns and aspirations for AI adoption. Anthropic supplied technical and practical content, and Teach For America supplied the knowledge about AI in pK–12 education, drawing on the course it has produced for its constituents since 2023.